**Q: I'm away from my dev machine and can't set anything up on this device. Is there any way to use Claude Code?**

A Claude Code cloud session fits that case. It needs no local setup and no Docker. By default, a cloud session isolates shell commands and file edits in a virtual machine hosted by Anthropic.

There are two requirements. Cloud sessions need a Claude subscription, and cloning a GitHub repository into one needs a connected GitHub account. Among Claude Code's six isolation approaches, cloud sessions are the one with no setup effort; the others, such as the sandbox runtime, a dev container, or your own VM, all take some.